**A skill reported as disabled when opening a pull request**

Ravi copied a friend's Claude Code settings to set up his new work laptop quickly. The first time he tries to open a pull request for his API client, Claude Code answers `Skill "ship-local" is disabled via skillOverrides`.

The message means that an entry under the `skillOverrides` setting is turning off `/ship`, the Claude Code command that opens a pull request or merge request. Ravi finds the `ship-local` entry under `skillOverrides` in his settings and removes it.

`/steward`, which starts Claude's ongoing work on an already open pull request, can be blocked the same way. In that case the message names `steward`, and that command's entry is the one to delete. If the entry sits in managed settings, Ravi has to ask his administrator to change it.